**Surely Claude's ID tokens are RS256, since that's the OpenID Connect default? I left my verifier on that setting and signatures fail.**

RS256 is the OpenID Connect default, but signing in with Claude (currently in beta) departs from it: an app's ID tokens are signed with ES256 unless you switch the app to RS256 in the Claude Console. A verifier pinned to RS256 will therefore reject tokens from an app that hasn't been switched.

Set the verifier to ES256, or change the app's setting. The discovery document lists both algorithms, but accept only the one that your app is set to, except during a switch. Fetch the keys from the discovery document's `jwks_uri`, and select the right one with the `kid` and `alg` in the ID token's header.